`updated_at` on a Claude API telemetry destination (beta) moves every time an update sets a header value. The headers in question are the request headers, such as a collector's `authorization` header, that the API sends with each OpenTelemetry delivery. Sending a value identical to the one already registered still counts as a change. Header values are write-only, and reads show only `header_names`.